Tomás, a science tutor, spent much of one session with Claude tracking down why his study app rendered nothing. Now he is starting a fresh build for another student and doesn't want to repeat that hunt.

The remedy is to write known quirks into the opening prompt, whether he learned them in earlier Claude sessions or through his own debugging. The anatomy explorer built on `@ebi-gene-expression-group/anatomogram` shows why. Its SVGs render invisible by default, and their UBERON IDs (the ontology identifiers used to target elements) get stripped during optimization. Without notes on those two points, Claude writes working code that produces a blank screen and then spends iterations diagnosing it.

Tomás adds a short section of known problems and their fixes to his prompt so Claude can account for them from the first version.